# Architecture decision record: the pipeline determines the served plugin version

**Status.** Accepted for organization-owned Claude Enterprise plugins released through the Plugins API.

**Context.** Both our pipeline and our claude.ai administrators create versions. A plugin tracks its newest version (`latest_version_id`) and the one members receive (`served_version_id`). Once a version has been chosen, the plugin is pinned for good, and versions from the API are stored without being served until someone chooses them. Versions from a Git synchronization behave the same way.

An administrator's save in claude.ai depends on where the pin was last set:

- **Through the API:** the save is stored and not served until chosen, regardless of which version was newest.
- **In claude.ai, with the served or a waiting version newest:** the save might become the served version unprompted, while `served_version_pinned` remains `true`.
- **In claude.ai, with any other version newest** (an unpromoted build of ours, say): the save is stored and not served until chosen.

A waiting version is one stored while its content scan decides whether it gets served.

**Decision.** Each run uploads a build, tests it, and promotes it by setting `served_version_id` with `POST /v1/organizations/plugins/{plugin_id}`. Runs that change nothing still send the request for the version already served. Rollback and roll-forward use the same call with an earlier or later version.

**Rationale.** The pin's origin is visible in no field, and a pin set through the API before November 8, 2026, must be treated as a claude.ai pin. Each successful request sets the pin through the API again.

**Consequences.** Every successful request cancels any wait, so administrators should not count on a waiting save being served automatically. The pipeline reads a build's scan from the version itself, since the plugin object shows only the served version's `content_scan`.